**Thread status events and cross-thread message events**

`session.thread_status_running`, `session.thread_status_idle`, `session.thread_status_rescheduled` and `session.thread_status_terminated` mark status transitions of individual threads in Claude Managed Agents, mostly in multiagent sessions. The `_idle` event carries `stop_reason`, and a single-agent session's primary thread also emits it when pausing at a session budget. Messages between threads in multiagent sessions have two events: `agent.thread_message_sent`, carrying `to_session_thread_id`, and `agent.thread_message_received`, carrying `from_session_thread_id`.